**Q: My retrieval setup for Claude keeps pulling the wrong passages. I split the documents into small pieces and embed them, but a piece on its own often makes no sense. How do people fix this?**

A: Try contextual retrieval. It improves the accuracy of RAG (retrieval-augmented generation, where retrieved passages are given to Claude to answer from) by adding context to each chunk before the chunk is embedded. The Claude Cookbook shows the technique, using prompt caching, in "Enhancing RAG with contextual retrieval" from September 2024.

For the wider system, see the Claude Cookbook's "Retrieval augmented generation" recipe from July 2024. It builds and optimizes a RAG system with Claude using two other techniques, summary indexing and reranking. Anthropic wrote both recipes, and both appear under RAG & Retrieval.